# Anatomy of a usage row

The Usage and Cost Analytics API, currently in beta, returns an organization's past token usage and cost as rows. For a Claude Console organization, the data resembles the Console's Usage and Cost pages. A call to `client.beta.organization.analytics.usage.list` in the Python SDK with `starting_at="2026-09-01T00:00:00Z"`, `ending_at="2026-09-08T00:00:00Z"`, `time_bucket_width="1d"`, `group_by=["model"]` and `limit=10` yields one row per model and day with usage, ranked by `total_tokens` from largest down. Here is one row from `GET /v1/organizations/analytics/usage`, with most `group` fields omitted:

```json
{
  "starting_at": "2026-09-03T00:00:00Z",
  "ending_at": "2026-09-04T00:00:00Z",
  "group": {"model": "claude-sonnet-5", "api_key_id": null, "actor": null},
  "usage": {
    "uncached_input_tokens": 1284500,
    "cache_creation": {
      "ephemeral_1h_input_tokens": 0,
      "ephemeral_5m_input_tokens": 215300
    },
    "cache_read_input_tokens": 3200000,
    "output_tokens": 891000,
    "total_tokens": 5590800,
    "server_tool_use": {"web_search_requests": 12},
    "requests": 4210
  }
}
```

The two timestamps bound the period, here a single day. The `group` object says what the row is about. Only `model` is filled in, because it is the only grouped dimension; `api_key_id`, `actor`, `workspace_id`, `service_tier`, `agent_id` and `session_id` are all `null`.

The `usage` object holds the measurements. Input is split into uncached tokens, cache creation (with separate 1-hour and 5-minute fields) and cache reads. In this row those figures plus `output_tokens` add up to the 5,590,800 in `total_tokens`. The row also counts 4,210 requests and 12 web search requests.

Changing the request changes the question answered. Grouping by workspace, API key, service tier or requesting identity attributes spend. Ranking by tokens, requests or cost exposes top consumers, and hourly or per-minute buckets give a finer time series. Claude Enterprise organizations can also break results down by claude.ai project and project tag.